To see what a `Setup` hook wrote to stdout or stderr, and which exit code it returned, during a non-interactive Claude Code run with `-p`, launch with `--output-format stream-json --verbose`:

```bash
claude -p --maintenance --output-format stream-json --verbose "your prompt"
```

The run's output then contains those three pieces of information, and it carries them in one form only, as `hook_response` events.